At two in the morning, an infrastructure engineer spots a suspicious setting in a configuration file and starts building an explanation around it. He hasn't opened a dashboard yet.

Anthropic's On-Call Kit warns against this order of work. An example entry tagged `#process` in its `lessons.md` template describes an hour spent on a plausible config theory that the metrics didn't support, with the root cause given as config review before data review. The rule it draws is to query the data first, then theorize: "Config tells you what *could* go wrong; metrics tell you what *did*." For the engineer, that means checking the metrics before committing to the setting as the cause. The example notes that this lesson was promoted to rule 5 of the kit's CLAUDE.md.